If you want to hand Claude a task, disconnect, and check the result on your phone afterward, it matters where the code runs. A plain local Claude Code session stops once you disconnect. Adding Remote Control, the feature for chatting with a local session from claude.ai or the mobile app, helps only as long as that session remains open on your computer. The option that survives a disconnect and follows you from device to device is the Claude Code cloud session, which runs on a cloud VM.